**`MCP::Client::Stdio` in the Ruby MCP client**

`MCP::Client::Stdio` is the stdio transport that the Ruby Model Context Protocol (MCP) tutorial client uses to reach a server. It receives a command and the script path as arguments; the command is chosen from the script's `File.extname`, covering Ruby, Python and Node.js servers. The transport is handed to `MCP::Client`, which connects and then lists the server's available tools.

```ruby
@transport = MCP::Client::Stdio.new(command: command, args: [server_script_path])
@mcp_client = MCP::Client.new(transport: @transport)
@mcp_client.connect

tool_names = @mcp_client.tools.map(&:name)
```